**Using Pydantic v2 with Anthropic's Python library**

Projects on version 2 of the Pydantic data-model library were first supported by Anthropic's Python package on 2023-08-16, and the release that brought this was 0.3.10. Nearly two months later, on 2023-10-11, the client received Pydantic methods described as forwards-compatible. That second step came in release 0.3.14 of the Anthropic Python SDK, anthropic-sdk-python.